# Troubleshooting: Claude Code forgets the model I chose with /model

**Symptom.** You selected a model with `/model`, but a new Claude Code session opens on another one. `/status` shows the current model.

**Cause 1: the pick was temporary.** Pressing `s` in the `/model` picker, or launching with `--model`, lasts for a single session. Open the picker and press `Enter` to save a default.

**Cause 2: a project or managed setting came back.** `/model` can override a model set in project settings or in managed settings, which administrators control, but that setting reapplies whenever a new session begins. An organization default can also take priority.

**Cause 3: `ANTHROPIC_MODEL` is set in your shell.**

```bash
echo "$ANTHROPIC_MODEL"
```

If this prints a value, Claude Code returns to that model at the next launch, whatever you saved. The similarly named `ANTHROPIC_DEFAULT_MODEL` is not the culprit: a choice saved with `/model` outranks it on later launches.

**Cause 4: the choice never saved.** Treat this as a case of a change made in Claude Code being lost in new sessions.

**Cause 5: the session was resumed.** Sessions opened with `claude --resume` or `--continue` have their own rules and normally keep their saved model.

**Cause 6: a newer model replaced your pick.** Save a full model ID with `/model` to hold one version in the terminal.

**For admins on embedded platforms.** If a managed model setting seems to be ignored, check whether the platform embedding Claude Code sets `CLAUDE_CODE_PROVIDER_MANAGED_BY_HOST`. There, the host's model configuration takes precedence over managed model settings. A managed `availableModels` allowlist still applies unless the host provides one of its own.